Before recommending a tool to her client, a freelance marketing consultant named Ingrid wants to see how it divides up the work of reading old material, writing new copy and checking the result. Her client asked for the names of the parts involved.

The Brand Voice plugin in the Claude marketplace includes five agents. The `content-generation` agent generates brand-aligned sales and marketing content. The `conversation-analysis` agent analyzes sales call transcripts, and the `document-analysis` agent analyzes brand documents. The `discover-brand` agent autonomously searches enterprise platforms for brand-related documents, transcripts and design assets. The `quality-assurance` agent validates content and brand guidelines against brand standards. Ingrid can point out that the name `discover-brand` appears more than once in Brand Voice: it is also the name of a skill and of the `/discover-brand` command.